Tom is updating an onboarding checklist for the developers who maintain his agency's Python MCP server. One step says to open the Tools section and click "List Tools", and two newcomers have reported that no such button exists.

The checklist describes version 1 of the MCP Inspector, the browser-based tester included in the Python MCP SDK. In version 1, a developer clicked "List Tools" to see all the tools that the server provides. The command `mcp dev mcp_server.py` now starts version 2, in which the Tools tab lists the server's tools without a "List Tools" button.

Tom can delete the click. The corrected steps for version 2 are to turn on the switch on the server's card, which replaces version 1's "Connect" button, and then open the Tools tab, where the tools are listed.